Before a meeting with her mentor, a junior accountant named Leila wants a written comparison of three firms she might apply to. Her mentor tends to ask, "Where did you read that?", and a few chat-length answers would leave her with nothing to point to.

What fits is Research in the Claude app, the feature for in-depth analysis. Its output is a thorough report with source citations, so Leila can see where the information came from and bring those references to the meeting. To get it, she enables Research from the (+) menu in the chat bar and describes the three firms and the roles she is targeting. Research builds the report by searching across her tools and the web. Had she wanted only a quick, specific answer about one firm, Web Search would have been the feature to use.